**Questions and answers: how the On-Call Kit's incident log handles evidence**

These answers concern `templates/lessons.md`, the incident log template in Anthropic's On-Call Kit, and especially its investigation entry, the format for long or inconclusive investigations.

*What comes before calling something a mystery?*
The "Checked out on paper" field does. It lists every element that should make the system work, each one verified ✅. The template describes this as the signature move before declaring a mystery.

*What does the owner receive when a check couldn't be done?*
Under "Could not verify," the entry names what went unchecked and why, and supplies the exact one-line command the owner should run. The template's phrase is "hand the human a grep, not a mystery."

*How are discarded ideas and remaining doubt recorded?*
"Rabbit holes eliminated" sets each hypothesis beside the evidence that killed it. "Confidence" states a rough figure (~N%) and says by name what the leftover percentage represents.

*Should a responder begin with configuration or with data?*
With data, according to an example process entry dated 2026-06-14. Configuration reveals what could fail, whereas metrics reveal what actually did, so the data is queried first and theories follow. The example says the lesson was promoted to rule 5 of the kit's CLAUDE.md.

*What if the evidence itself looks impossible?*
An example GOTCHA (a one-line note on a tool or environment surprise) advises suspecting the measuring instrument first. Its invented illustration is a code-search tool that returns no matches for files containing multibyte UTF-8, because it silently handles them as binary. The result was an hour lost to phantom "reverted" code.